**Q: If I delete a Claude project, do I lose the pull requests it opened? And is there an undo?**

Your GitHub work is safe, but there is no undo. **Delete**, in the project's sidebar menu, removes the project along with its threads, its memory, and its files, and it turns off the project's scheduled tasks. The deletion can't be reversed.

Branches and pull requests that the threads pushed to GitHub aren't affected. If you might want the project again, choose **Archive** from the same menu, because an archived project can be brought back with **Unarchive** from the Projects page. Projects are in public beta on Pro, Max, Ultra, Team, and Enterprise plans.